**The case against a dedicated connector app**

Giving a connector its own OAuth app in the Claude Console may look tidy, but a person who uses both the product and the connector could end up with two accounts. In the signing in with Claude beta, both should run through one app: whichever already handles signing in with Claude, if the product has one, regardless of a separate Linked billing app. The cause of the duplication is the `sub` identifier, which every app assigns differently.